A learner who wants a completion badge with a verifiable link to share has to reach at least 80% on a 7-question quiz. Any score at that mark or above passes, while a lower score falls short. This 80% threshold applies to the final course quiz in Claude Academy's AI Fluency for Small Businesses, which is listed as taking 5 minutes.